Priyanka runs a small startup whose language-tutoring app is built on Anthropic's API. A learner wrote to ask whether Anthropic's rules about government requests protected only Priyanka's company, the paying account holder, or also the people chatting inside the app.

Anthropic's policy on governmental requests for user information names both groups: customers and end users of its services. Anthropic does not disclose information about either in response to a government request except under valid legal process, for example a validly issued subpoena or warrant. The same exception covers both: an emergency that Anthropic believes may result in imminent physical harm or death, where providing information without delay may avert it. Priyanka could therefore reply that the policy is not limited to the customer holding the account, since it refers explicitly to end users as well.